On the developer's laptop, a lesson-plan generator reaches Claude without trouble. Installed on the school district's server it cannot connect, because that machine reaches the internet only through a proxy.

The Anthropic Python SDK handles this through the `http_client` argument of `Anthropic(...)`. Import `DefaultHttpxClient` from `anthropic` and give it the proxy address:

```python
from anthropic import Anthropic, DefaultHttpxClient

client = Anthropic(
    http_client=DefaultHttpxClient(proxy="http://my.test.proxy.example.com"),
)
```

The district's real proxy URL replaces the placeholder, and the generator's `client.messages.create` calls stay as they were. `DefaultHttpxClient` is the right class here, in preference to a raw `httpx2.Client`, since it keeps the SDK's default timeouts and connection limits in place. A client from the `httpx` package is never an option. Async programs have a counterpart named `DefaultAsyncHttpxClient`.